After seeing her credit score, a freelance wedding photographer is puzzled. She knows the number but not what goes into it, and she can't tell whether the age of her accounts or a recent card application matters.

Intuit Credit Karma, a plugin in the Claude marketplace that can be added to Claude, addresses this question. According to its listing, the plugin provides a breakdown of the key factors affecting a user's credit score. The listing names six of them:

- payment history
- credit utilization
- credit age
- credit mix
- new credit inquiries
- total accounts

Both of the photographer's concerns, credit age and new credit inquiries, are on that list. She can add the plugin with the "Add to Claude" link on its page at claude.com/marketplace/plugins/intuit-credit-karma.